**We have `CLAUDE_CODE_ENABLE_TELEMETRY=0` on a few machines, so those send nothing to the collector in our Enterprise Admin Console, right?**

That's not how it works for signed-in developers. If you filled in **OTLP endpoint** in the console, `CLAUDE_CODE_ENABLE_TELEMETRY` set to `0` on the computer doesn't stop the export. To turn the export off, use the console's JSON.

With that endpoint filled in, Claude Code sends OpenTelemetry data only to your collector. The console's OTLP fields also replace the computer's OpenTelemetry address, protocol, resource attributes, and content settings. One local variable does survive: `OTEL_LOG_ASSISTANT_RESPONSES` set to `0` on the computer still applies, though it comes with some limits.